Whether Claude can modify data in a work or school Microsoft account is the admin's decision. If the admin has not allowed it, Claude only searches and analyzes. If the admin has, Claude may send email, update the calendar, create files, or send Teams messages, never going beyond the Microsoft 365 permissions the user already holds. Teams settings and permissions stay off limits in both cases. What the admin enables is the set of write tools in the Microsoft 365 connector.